How a device works technically (its principle of operation) and how it achieves its clinical effect (its mechanism of action) are two separate items in a generated device protocol. They appear together with the physical characteristics, every material touching tissue or blood, and the components with their functions. Power source and software or firmware version and functions are included when they apply. Anthropic's clinical-trial-protocol skill, in the anthropics/healthcare GitHub repository, groups these items as the Detailed Device Description of Section 6.1.